`session.id`, the ID returned by `sessions.create()` in Claude Managed Agents (beta), is the value that the Files API filter `scope_id` expects. It looks like `sesn_011CZx...` and must be passed verbatim, because the API validates the prefix. In the TypeScript SDK, handing over the field unchanged satisfies this:

```ts
const session = await client.beta.sessions.create({
  agent: agent.id,
  environment_id: envId,
});

const files = client.beta.files.list({
  scope_id: session.id,
  betas: ["managed-agents-2026-04-01"],
});
```